**Q: Our Anthropic organization has zero credits and no payment method right now. I was hoping calls via Apple's framework would be covered on Apple's side. Will they be?**

They won't. Claude for Foundation Models, the beta Swift package that exposes Claude through Apple's Foundation Models framework, sends each request from your app straight to the Claude API, and the response comes back the same way. Apple has no place in that path, which also means it sees neither your prompts nor Claude's replies. Charges land on your own Anthropic account at standard API pricing. Your organization therefore needs either an available credit balance or an active billing method, so set up one of the two in order to use the package.